**Q: Generated my eval dataset in a notebook. Regenerate it each time, or can I keep it?**

Keep it. Claude Academy's "Building with the Claude API" course saves the generated evaluation dataset to a file so that it can be loaded later, during evaluation. The Python code is:

```python
with open('dataset.json', 'w') as f:
    json.dump(dataset, f, indent=2)
```

Here `dataset` is the list of task objects that Claude generated, returned by the course's `generate_dataset()` function. Each object has a `"task"` property describing an input for the prompt being tested. Running the code creates `dataset.json` in the same directory as your notebook, written with two-space indentation because of `indent=2`. The file holds the list of tasks, ready for prompt evaluation.